**Deciding whether to cut a tunnel's connections**

Cutting a compromised Claude Enterprise MCP tunnel's connections is an Owner's job, but it isn't automatic in every incident. If the only thing at risk is an Owner's account, each tunnel gets checked first, and just a tunnel with an unknown certificate or token is cut; with no such tunnel, the Owner stops and informs the engineer. Otherwise the Owner opens https://claude.ai/admin-settings/tunnels (**Organization settings > Tunnels**) and, unless that was already done, picks the permanent **Archive** action in the tunnel's three-dot menu. The engineer is told afterward.